**Q: I keep hearing that Claude Tag changes how a team uses AI. My understanding is that people still decide the direction and Claude does the legwork. Is that how Anthropic pitches it?**

Yes. In "Building effective human-agent teams" (June 24, 2026), Anthropic says that with the release of tools like Claude Tag, humans and agents can work together in the same workspace, collaborating on goals that a whole team shares. The article compares this to a multiplayer game, "with teams of humans setting the strategy, and Claude executing the work." Anthropic contrasts it with the earlier "single-player" pattern, in which one person worked with one agent on individual tasks.